**I've run multiagent sessions on Claude Managed Agents for a while, and I'm trimming handlers for our single-agent services. Safe to drop every `session.thread_status_*` case there?**

Keep one if those sessions have a budget. Four events report thread status transitions: `session.thread_status_running`, `session.thread_status_idle`, `session.thread_status_rescheduled` and `session.thread_status_terminated`. You mostly see them in multiagent sessions, which is the source of your instinct.

The exception is that a single-agent session's primary thread also emits `session.thread_status_idle` when it pauses at a session budget. That event carries a `stop_reason`, which explains why the thread went idle. A strict handler that rejects unknown types would trip on it at exactly the moment the budget cap is reached.